Watch how long single conversations last in a high-volume agent on Claude Platform. Once they stretch far enough that the outputs from the first tool calls have no bearing on the current work, those early `tool_result` blocks are using context for nothing. That is the signal to bring in context editing, which clears such old blocks from the history as the conversation grows.